Reading clubs use a small platform whose member site runs NextAuth.js v4 and whose moderator tool uses `openid-client` v5. Both expect RS256 signatures, and both turn away people who log in with a Claude account.

Sign in with Claude, a Beta Service that can change during the beta, signs ID tokens with ES256 until the app is switched to RS256 in the Claude Console. One setting name fixes both libraries, though it lives in a different place in each. The name and value are:

```
id_token_signed_response_alg: "ES256"
```

For the moderator tool on `openid-client` v5, set `id_token_signed_response_alg` to `ES256` in the client's metadata. For the member site on NextAuth.js v4, set it to `ES256` in the provider's `client` option. These settings change only what each library accepts, not how Anthropic signs the tokens.